**Answering a weather question with a tool**

Suppose a user asks Claude, "What's the weather in San Francisco?" In a tool use setup, the weather data is fetched by the developer's server, which then hands Claude a result such as "Sunny". The server knows what to look up because Claude first sent a `toolUse` request, meaning a request to run a named tool, with a location parameter. The tool named in that request is `get_weather`, whose schema the server included with the question. This example appears in the Claude Academy course "Claude with Amazon Bedrock".